**Setting up claude-tag-plugins**

The anthropics/claude-tag-plugins repository, which contains plugins that connect @claude to SaaS services, has only two runtime dependencies: `curl` and `jq`. Both are used by the scripts bundled with the plugins. No package manager setup is needed, so a contributor is ready after cloning the repository and changing into its directory:

```sh
git clone https://github.com/anthropics/claude-tag-plugins.git
cd claude-tag-plugins
```